Booking a desk or planning office use through plain-language requests to Claude is the purpose of a Claude marketplace listing that links Claude to an organization's workplace. The platform behind it is one that teams rely on for managing desks, rooms and hybrid office schedules and for optimizing the planning and use of their workplace. That platform is Robin, and the listing's name is "Robin (Workplace)".